**One header that stays the same across three platforms**

Moving a compliance review case request from the Claude API to Claude Platform on AWS or to Google Cloud (Anthropic managed) changes the URL and the way the request authenticates. One line of the example curl command carries over unchanged: the version `2026-10-21`. Each platform's example for the beta List Review Cases endpoint, `GET /v1/compliance/review/cases`, passes it in the optional `anthropic-version` header, as in this Claude API call:

```bash
curl https://api.anthropic.com/v1/compliance/review/cases \
    -H 'anthropic-version: 2026-10-21' \
    -H "Authorization: Bearer $ANTHROPIC_API_KEY"
```